**Matching maintenance jobs to text editor commands**

A maintainer inherits a small module with a bug, tangled structure, no documentation and no tests. Each of those gaps corresponds to a typical use of Claude's text editor tool (`str_replace_based_edit_tool`), the Anthropic-defined tool for working on text files through the Messages API:

- Debugging covers anything from syntax errors to logic issues.
- Refactoring improves structure, readability and performance through targeted edits.
- Documentation generation adds docstrings, comments or README files.
- Test creation produces unit tests from Claude's analysis of the implementation.

All four jobs draw on the same command set: `view`, `str_replace`, `create` and `insert`. The maintainer's application must handle each command, because Claude requests operations and the application performs them.

Once a supported model such as `claude-opus-5-6` has examined a file, it may change it with `insert`, which places text at a specific line number, or with `str_replace`, which names the old text and the text that replaces it. A docstring could arrive as an insertion. A missing colon could arrive as this `tool_use` block:

```json
{
  "type": "tool_use",
  "id": "toolu_01A09q90qw90lq917835lq9",
  "name": "str_replace_based_edit_tool",
  "input": {
    "command": "str_replace",
    "path": "primes.py",
    "old_str": "for num in range(2, limit + 1)",
    "new_str": "for num in range(2, limit + 1):"
  }
}
```

The application reads `path`, `old_str` and `new_str`, swaps the text in the file, and tells Claude the result. The value of `old_str` must match the file exactly, whitespace and indentation included. Claude then wraps up with a full account of its findings and its changes.